Consider a Compliance Access Key that holds `read:compliance_org_data` and nothing more. It may read Security posture results from the Compliance API, but it lacks both `read:compliance_user_data` and `read:org_audit`, so `comments_status` is `not_permitted` and no attester or comment appears. Swapping its scope for `read:compliance_user_data` alone produces a 403. Holding the two `read:compliance_` scopes together, or holding `read:org_audit`, meets the scope requirement for the field that names who attested, `attested_by`.